QuickDesign's pre-generation checklist, part of the QuickDesign skill in the anthropics/claude-plugins-community repository, sets how many reference images each role receives. Subject identity, such as the person in an avatar photo, gets one reference. A product or prop gets as many angles as the user provided, which the checklist puts at typically 1 to 3. References are images passed to the QuickDesign CLI with a repeatable flag, as in this example with one identity photo and two product photos:

```bash
--reference-image /path/to/avatar.jpg
--reference-image /path/to/product-side.jpg
--reference-image /path/to/product-top.jpg
```